A contractor joining a solar-installer quoting product runs the agent script and finds that the SDK client cannot pick up her IAM role's credentials, even though her AWS profile is configured. She considers pasting keys into the script.

For Claude Managed Agents on Amazon Bedrock (beta), the first remedy is upgrading to the latest SDK version. If the problem remains, AWS CLI version 2 can export the profile's credentials into the current shell. She substitutes her own profile name for `my-profile`:

```bash
eval "$(aws configure export-credentials --profile my-profile --format env)"
```

From then on, that shell uses the exported credentials ahead of `AWS_PROFILE`. They do expire. When that happens, she reruns the command and also restarts her program.